**Decision guide: should your MCP server define prompts?**

A server built on the Model Context Protocol (MCP) can define prompts, meaning ready-made instruction templates that clients use so they don't have to compose their own. The questions below help a server author judge how much a prompt would add.

**Does the server have a specific focus area?** Prompts are particularly valuable when it does. Document management, data analysis and code generation are typical cases. A focused server can give its users battle-tested prompts that make effective use of the server's own tools.

**Is a short request already good enough?** It can be. Asking Claude to "Convert report.pdf to markdown" works fine with no server prompt at all. The argument for a prompt is the size of the likely improvement: a detailed version that has been thoroughly tested, handles edge cases and states specific formatting rules will probably give much better results. That gain is probable and not guaranteed.

**Would knowledge of the server improve the instructions?** A prompt can be tailored to the domain that the server covers and to the capabilities that it has. This benefit is called specialization. On a document server, for instance, the prompt can describe the markdown structure to add.

**Will more than one application connect?** A prompt defined on the server is reusable, so multiple client applications can draw on the same well-crafted text, and none of them needs to write its own version from scratch.